Amara produces live cooking classes in a custom web app and wants the studio's name to appear on the chef's camera picture, already part of the video that goes out. She asks her developer whether the image can be altered before it leaves the browser.

It can. The Zoom Video SDK for Web includes a `VideoProcessor` class which, according to the reference in the partner-built Zoom plugin (anthropics/knowledge-work-plugins), lets a developer intercept and modify video frames before transmission. A frame is one still image in the video.

The reference names custom overlays, effects, face detection "and more" as reasons to use the class, and a studio name counts as an overlay. The developer extends `VideoProcessor` and writes a `processFrame(input, output)` method that draws the original frame and then adds the text on top.